**SEP-2567 and the scope of its critique of sessions**

SEP-2567, "Sessionless MCP via Explicit State Handles," is a Standards Track proposal for the Model Context Protocol (MCP), created 2026-03-11 and now in Final status. It identified problems with tying behavior to protocol sessions, among them an undefined session lifetime and list endpoints that cannot be cached across sessions. The proposal argued that these problems apply whether sessions are mandatory, as the spec then had them, or merely optional. As a Final proposal it is a historical record, and the current MCP specification holds the authoritative requirements.